Two administrators at a hotel group disagree about how to get Outlook and Teams access onto staff copies of Claude Desktop. Ines prefers a central console, while Bram builds settings in the app and pushes them out with the device-management tool.

Either route adds the Anthropic-hosted remote Microsoft 365 connector to Claude Desktop on 3P.

In the Enterprise Admin Console, Ines goes to **Organization settings > Desktop 3P > Connectors** and selects **Add** under **Managed MCP servers**. She chooses **Microsoft 365** under **Remote templates** and enters the Client ID, Tenant ID, and Scope. Selecting **Save changes** deploys the configuration.

In the in-app configuration window, Bram opens **Connectors**, selects **Add server**, picks the same template, and enters the same values. After **Save Changes**, he still has to deploy the configuration through his device-management tool.

If they want the connector read-only, they revoke the write scopes in Entra before deploying.